**Q: How does a generative AI model actually come up with its answers?**

It writes them word by word, choosing each word based on what tends to follow the words before it. Claude Academy's AI Capabilities and Limitations course calls this Next Token Prediction and presents it as the core mechanism of generative AI. An answer is composed piece by piece as the model goes, guided by patterns of which words usually come after which. The course treats this mechanism as the starting point for understanding both what such a model does well, like summarizing or explaining a common concept, and where it invents things, like a citation or a statistic.